**Can we keep Claude out of our confidential Office files and email?**

*Our files are already tagged with Microsoft Purview labels. Is there a way to make the Claude add-ins in Office respect those tags?*

Yes, through sensitivity label blocking, available on Enterprise plans for members who sign in with an account in your Claude organization. Your organization picks the Microsoft Purview sensitivity labels that Claude for Excel, PowerPoint, Word, and Outlook should not work with. As long as a document or email carries one of those labels, Claude does not read it, and the task pane displays a message in its place. Coverage is partial: some files and surfaces are not checked, so keep your organization's own access controls in place and don't treat label blocking as a replacement for them.